**Requests that come 30 minutes apart**

An on-call assistant that receives a question roughly every half hour would find the default 5-minute Claude prompt cache expired each time. Bridging each gap by pre-warming alone would take a `max_tokens: 0` request to the Messages API at least every 5 minutes. For gaps of this length, the recommended course is a longer-lived entry instead. It suits prompts used less often than every 5 minutes but more often than every hour, and it is called the 1-hour cache duration.